**Claude in Slack says an extra usage limit was reached and it couldn't finish. Can someone raise that, or am I stuck until it resets?**

Either route works. Claude Tag has two extra usage messages, one for your individual extra usage limit and one for the organization's extra usage limit, and both clear the same two ways. You can ask a claude.ai organization owner to raise the limit in the claude.ai admin settings under **Usage**. Or you can wait for the limit to reset, which happens when the next usage period starts. Once an owner has raised it or the period has reset, mention Claude in the same Slack thread to retry.